**Q: First time making a Claude plugin. Is there a real one I can look at, and do I need a compiler or bundler?**

Look at Anthropic's `knowledge-work-plugins` repository at github.com/anthropics/knowledge-work-plugins. It holds the role plugins listed in Anthropic's directory, and each is a working instance of the plugin folder layout.

Read the `productivity` plugin first because it's compact: a short manifest, an `.mcp.json` (the file that references MCP servers), and four skills, with no build step. You probably won't need build tooling either. Most plugins have no build step, since they consist only of Markdown and JSON.

Copy the example's structure rather than its contents, and write your own manifest values and skills.